`sudo -v` opens the command that stores a new connect token on a Docker Compose install of a Claude Enterprise MCP tunnel. Everything runs inside a subshell. The prompt reads the token without echoing it, and `[ -n "$TOKEN" ]` lets the write happen only when the token isn't empty. Run it from the deployment directory:

```bash
(
  sudo -v && printf 'Connect token: ' && read -rs TOKEN; echo
  [ -n "$TOKEN" ] && printf %s "$TOKEN" |
    sudo install -m 0400 -o 65532 -g 65532 /dev/stdin data/connect-token &&
    sudo ls -l data/connect-token
)
```

The final `ls -l` listing should show the current time and a size above zero.